A tech lead wants an independent agent in Claude Code that reviews pull requests. Her repositories span several programming languages, and she would rather not paste every language's best practices into that one agent's instructions.

Anthropic's "Skills explained" guide suggests using Skills and subagents together when the goal is subagents with specialized expertise, and code review is its example. A subagent is a self-contained agent with its own context and tool permissions. A Skill is a folder of instructions, scripts and resources that Claude loads when relevant. In the guide's example, a code-review subagent can use Skills for language-specific best practices.

The pairing combines the independence of a subagent with the portable expertise of Skills. The lead defines the code-review subagent for the workflow and keeps the language guidance in Skills, where other agents or conversations can apply the same expertise.